**When timeouts break a blocking MCP call**

Holding a connection open until a job finishes is possible, but it works poorly beyond a few seconds. The connection stays tied up for as long as the operation runs, and timeouts imposed by many clients and by transport intermediaries get in the way. A Model Context Protocol (MCP) server can avoid this by replying with a durable task handle and letting the client poll for the outcome. That connection-sparing approach is provided by the MCP Tasks extension.